Before adding a contract-tracking plugin for her colleagues, an IT administrator at a design studio wants to know how many functions it exposes and how to recognize them by name.

For the Signeasy plugin in the Claude marketplace, the count is 24 tools. Every one of them begins with the prefix `signeasy_`, so the administrator can identify them at a glance. The names cover six areas, with one example of each shown here:

```
signeasy_create_signature_request
signeasy_query_contracts
signeasy_list_documents
signeasy_list_templates
signeasy_list_workspaces
signeasy_get_account_info
```

In order, these stand for signature requests, contracts, documents, templates, workspaces and account information. The full list of 24 appears under the Tools heading on the Signeasy page at claude.com/marketplace/plugins/signeasy.